Mei wrote a small wrapper that sends her team's zipped plugin collection off for a trial check. It handles exactly two failure codes and crashes on anything else. One morning it crashes.

Her wrapper calls the Claude API endpoint Validate Plugin Marketplace Archive (`POST /v1/organizations/plugin_marketplaces/validate_archive`), which tests whether a marketplace `.zip` would synchronize into claude.ai. Its specific codes, `unsupported_charset` (400) and `sandbox_egress_restricted` (403), are not the complete list of failures. Like any method in the Claude API, it can also return the general HTTP errors. An archive larger than 32 MB gets a 413, and a file part without a filename, a second archive part or any other form field gets a 400.

Mei adds a default branch for every other error status. This Plugins API endpoint serves Claude Enterprise organizations only, excluding Claude Platform (Claude Console) organizations and those with HIPAA readiness enabled.